# Worked example: starting the Go MCP weather server on Windows

Priya wants to build the Model Context Protocol (MCP) weather server in Go on a Windows machine. With Go 1.25 or higher installed, she opens PowerShell and runs five commands:

```powershell
md weather
cd weather
go mod init weather
go get github.com/modelcontextprotocol/go-sdk/mcp
new-item main.go
```

A colleague on macOS or Linux would type `mkdir weather` and `touch main.go` for the first and last steps and leave the middle three alone. The `go get` command brings in the MCP Go SDK.

She then opens `main.go` and writes the package clause, the imports and two constants. The SDK's import string matches the path that she gave to `go get`:

```go
package main

import (
	"cmp"
	"context"
	"encoding/json"
	"fmt"
	"io"
	"log"
	"net/http"
	"strings"

	"github.com/modelcontextprotocol/go-sdk/mcp"
)

const (
	NWSAPIBase = "https://api.weather.gov"
	UserAgent  = "weather-app/1.0"
)
```

`NWSAPIBase` is the address of the National Weather Service API, and `UserAgent` is the string that the server sends in its `User-Agent` header.

Her next step is the input for `get_alerts`, one of the server's two tools. A tool is a function that the LLM can call with user approval, and in this server its input is declared as a Go struct:

```go
type AlertsInput struct {
	State string `json:"state" jsonschema:"Two-letter US state code (e.g. CA, NY)"`
}
```

The two tags do different work. The `json` tag makes the parameter's name `state`, and the `jsonschema` tag supplies its description, here a two-letter US state code such as CA or NY.